To see signed contracts side by side with their counterparty, dates, value and negotiated provisions, a user of the PandaDoc plugin for Claude can have a register built. The entries are drawn from PandaDoc's extracted metadata, and every value carries a label showing its level of confidence. According to the Claude marketplace listing, the skill that does this is named `pandadoc-contract-register`.